The outreach-composer skill in Anthropic's small-business plugin gives Claude a rule for result figures in outreach emails: "Pull the number from actual customer data, or leave the claim out." The rule also covers owners who have no comparable result to cite. In that case the email should say what the owner does, and Claude should not invent evidence to fill the gap. The instruction appears in the skill's gotchas file as the remedy for the mistake it calls "an invented result."